A working agentic development environment on Amazon Bedrock, tuned to the attendee's own team, was the outcome promised in the description of a 45-minute session at Code with Claude. The environment was to be built on Claude Code, with team conventions supplied through CLAUDE.md and everyday workflows made into reusable agent skills. This San Francisco session was named "From Code to Orchestration: Building with Claude in Amazon Bedrock."